**Q: If I send Claude Code a new message mid-turn and a tool call finishes afterward, does my PostToolUse hook still fire?**

Yes, as of Claude Code 2.1.319 (November 6, 2026). That release changed PostToolUse hooks, the hooks that follow a tool call, to run on tool calls that finish after a new message interrupts the turn.

Watch the time limit: in this situation the hook gets up to 10 seconds to finish. If your PostToolUse hook does slow work, consider whether it can complete within those 10 seconds when a turn has been interrupted. The 10-second figure was given for this interrupted-turn case. Run `claude --version` to check that you're on 2.1.319 or later.